**Design note: how sharing rules shape two prompts in AI Fluency for Scientists**

AI Fluency for Scientists (beta), a Claude Academy course, asks learners to meet two needs together. One is context: without information about your work, AIs tend to give generic answers, so learners supply Claude with their research, methods and goals and make that knowledge last between sessions. The other is control over data. Before handing an AI any work, learners plan how they will collaborate with it and set rules for what they are comfortable sharing. Those rules are kept in a file called "sharing rules".

The lesson "Let Claude interview you" refers to that file in both of its main prompts. The interview prompt starts by having Claude add the attached sharing rules file to the learner's folder, and continues:

```
Then interview me so you can fill in the files you set up for me. Ask one question at a time, ten at most.

Then fill in the files and keep me updated on what you are doing.
```

This wording fixes the pace at a single question, caps the interview at ten questions, and asks Claude to report on its progress.

The second prompt has Claude create an "experiments" file, a table of five things the learner will try with Claude. It ends with a check against the same rules:

```
Tell me if any experiment needs material that my sharing rules say not to share, and suggest an openly available substitute.
```

Claude is therefore asked both to flag a conflict and to propose openly available material that could take the restricted material's place.